**Branching, deleting and paging through conversations**

Noah is building a writing tool for screenwriters. Users want to try an alternate ending without losing the original conversation, discard drafts they no longer need, and browse a long history one page at a time. Version 0.1.51 of the Claude Agent SDK for Python covered these needs with new session management features.

It added `fork_session()` for branching a session, `delete_session()` for removing one, and offset-based pagination for session listing. From version 0.1.60, `delete_session()` also removed the session's subagent transcript directory.

Version 0.1.51 brought two more additions that suit Noah's app. The `task_budget` option handles token budget management. `SystemPromptFile` added support for the `--system-prompt-file` CLI flag, which fits the long house-style prompt that he keeps in a file. He needs 0.1.51 or later for all of these.